Field notes from orchard workers reach a farm management app as free text. Claude turns each note into JSON, and the app's importer accepts only records that match one fixed definition. The developer's current fix is a loop that asks again whenever a record fails the check.

On Claude Platform, structured outputs is the recommended choice when JSON must follow a schema, meaning a fixed definition of its shape. The importer is that case, so the developer should use structured outputs on a model that supports it.

The same app also produces a weekly briefing in the grower's own text layout, which needs more flexibility than a schema allows. Prompting techniques suit that job: specifying the exact format, giving examples, grounding answers in retrieval, or prefilling the response. Prefilling is not supported on Claude 4.6 and later models or Claude Mythos Preview.